The SmartBear plugin is a listing in the Claude marketplace on claude.com. Its job is to connect Claude to tools made by SmartBear, and it makes that connection through the SmartBear MCP server. The listing sits among the marketplace's plugins and carries an "Add to Claude" link, which opens in a new tab.